If a Claude Code skill or command asks for one model in its `model` frontmatter yet runs on the session model, the requested model may be blocked by the organization's `availableModels` allowlist, which causes the override to be ignored. Skills and commands that execute in a subagent get the subagent's fallback model handling instead. There is a separate gap to close when the Default model is itself left off the list: to keep skills and commands from running on it, the administrator sets `enforceAvailableModels` alongside the allowlist.